# How to Add the Claude Code CLI to a Devcontainer

This how-to uses the Claude Code CLI feature from Anthropic's anthropics/devcontainer-features repository on GitHub. That repository holds Dev Container Features, which a devcontainer enables through entries in its configuration file, and one of them installs the Claude Code CLI.

## Step 1: Open the configuration file

Find the `devcontainer.json` file for your devcontainer. The feature is enabled by adding it there.

## Step 2: Add the feature entry

Insert this block:

```json
"features": {
    "ghcr.io/anthropics/devcontainer-features/claude-code:1.0": {}
}
```

The key inside `features` is the reference to the feature, `ghcr.io/anthropics/devcontainer-features/claude-code:1.0`. Its value is an empty object, `{}`. Copy the reference exactly, including the `:1.0` at the end.

## Step 3: Leave Node.js to the feature

You do not have to arrange Node.js yourself before using the feature. The Claude Code feature depends on Node.js automatically, and it will install Node.js in the case where it is not already there.

## Result

With the entry in `devcontainer.json`, the devcontainer uses the feature that installs the Claude Code CLI, and Node.js is added alongside it if it was missing.